An in-house lawyer at an education startup must tell her product team whether a copyright complaint against a removed course page has any strength. The takedown skill in the ip-legal plugin of Anthropic's claude-for-legal repository, run as `/ip-legal:takedown --respond`, assesses a received DMCA notice on five questions. Is there a license, whether negotiated, implied, Creative Commons, a prior settlement or an assignment? Is the use fair use under the *Lenz* four factors, walked honestly because the analysis is for the recipient's side and not for the response? Is the notice defective? Did the host comply with §512(g) by giving notice and an opportunity to counter? Is the sender a troll, meaning someone with a repeat pattern of overbroad takedowns on this platform? The answers are a first-pass assessment, and every merit call remains counsel's.